Looking for Claude's replies right after submitting an asynchronous batch from Python turns up none, because the submission hands back a description of the batch instead. Two attributes on it matter next: `processing_status` shows where the batch stands, and `id` is the value that follow-up calls require. This batch object is what `client.messages.batches.create(...)` returns in the Anthropic Python SDK for the Claude API's Message Batches API.

```python
# message_batch was returned by client.messages.batches.create(...)
batch = client.messages.batches.retrieve(message_batch.id)
if batch.processing_status == "ended":
    for result in client.messages.batches.results(message_batch.id):
        print(result.custom_id)
```